**When to append Claude's reply**

An ebook converter appends each Claude reply to its history the moment it arrives. One day the process throws an exception while pausing for a long conversion, and the history ends with a tool call that has no result.

A loop for async tools on the Claude Messages API avoids this through ordering. It stores a response in `messages` only after every call in it has a result. The risky stretch is a hold, when the loop leaves a call to the `wait` tool unanswered until background work finishes or time runs out. Anthropic's Python sample for `claude-opus-5-6` holds first, builds `first_results` with one `tool_result` per call, and writes to the history last:

```python
add_response(response.content)  # appends the assistant message
add_results([*first_results, *late_results])  # appends the user message
```

`late_results` are the final results of finished background calls. An error during the hold occurs before either line, so no call is left unanswered.